An admin holding a read-only Stripe restricted key may hesitate at the Claude Tag connect form, because no field has "restricted" in its label. The key still has a place there. It goes in the field labeled **Claude's secret key**, whose wording names the field and sets no requirement about which type of Stripe key is entered.